Whether the vectors exist yet decides how to make Voyage AI Matryoshka embeddings (vectors with coarse-to-fine representations inside them) shorter. For ones sitting in storage, cut each vector down to its leading dimensions, and do not skip normalizing it again afterward. For ones about to be requested, let the API do the shortening by adding the `output_dimension` parameter, for instance `output_dimension=256`. Both routes apply to Voyage AI models that support multiple output dimensions, `voyage-code-4` among them.